A school district's IT developer maintains a bot that enters timetables into a desktop application. It runs on Claude Sonnet 4.5 with the `computer_20250124` tool, and he is checking which models remain an option.

`computer_20250124` is a beta version of the computer use tool, which gives Claude screenshot, mouse and keyboard control. It needs the `computer-use-2025-01-24` beta header and is meant for Claude Sonnet 4.5, Claude Haiku 4.5, Claude Opus 4.1, Claude Sonnet 4 and Claude Opus 4.

Four of those five are retired on Anthropic-operated platforms: Claude Sonnet 4.5, Claude Opus 4.1, Claude Sonnet 4 and Claude Opus 4. Claude Opus 4.5, which uses the `computer_20251124` version instead, is deprecated on those same platforms. Partner-operated platforms set their own retirement schedules, so his answer depends on where the bot runs. Retirement dates and recommended replacements appear under Deprecation history on the Model deprecations page.